CKAN MCP Server, which the Claude marketplace lists for exploring CKAN-based open data portals, includes six tools beyond its dataset, resource, DataStore, SPARQL, organization, group and tag tools. They are `ckan_get_mqa_quality`, `ckan_get_mqa_quality_details`, `ckan_analyze_datasets`, `ckan_catalog_stats`, `ckan_status_show` and `ckan_find_portals`. The listing gives these tools by name only, without individual descriptions.